A user who matches several policies receives only the first one under the default behavior of the Claude apps gateway. Administrators distributing Claude Code plugin marketplaces by group therefore write a policy for each group and sort them so the intended group's policy is matched before any other. A marketplace listed in one policy doesn't carry over into another, because the maps aren't merged. Each policy needs the group's full set of marketplaces in `extraKnownMarketplaces`, the key that registers a marketplace on a machine.